**Trademark Clearance Screener and Cease & Desist Drafter**

The Trademark Clearance Screener is an agent in the `ip-legal` plugin of Anthropic's Claude for Legal repository. It does first-pass clearance with a knockout check and confusion heuristics. The plugin's Cease & Desist Drafter either drafts or triages a C&D (cease and desist), calibrated to the user's enforcement posture. The Screener uses the first command and the Drafter the second:

```
/ip-legal:clearance
/ip-legal:cease-desist
```